A developer runs a code-review bot for a logistics company. Before every prompt change, she copies the bot's old configuration into a spreadsheet, because she assumes that an edit overwrites what was there.

Claude Managed Agents, a beta feature of Claude Platform, doesn't overwrite it. An agent is a persistent object that holds the model, system prompt and tools, and it is immutable per version. An update that changes the agent creates a new version and leaves the existing version as it was.

A session, which is a run of the agent in an environment, can name a specific version when it is created. In the Java SDK, this value is passed to `.agent(...)` on `SessionCreateParams.builder()`:

```java
BetaManagedAgentsAgentParams.builder()
    .id(agent.id())
    .version(agent.version())
    .build()
```

Her prompt change therefore adds a version to the agent and doesn't alter the earlier one.